A woman returning to a pantry dreads explaining her household details all over again to a different volunteer. FreshTrak, Mid-Ohio Food Collective's software, was made for the pantry side of that desk. It records each visit so that every neighbor, the Food Collective's word for the people it serves, is welcomed consistently and never has to repeat information already shared. Mark Mollenkopf, the Food Collective's Director of Software Engineering, built it, and its first iteration came 17 years before Anthropic's case study on the organization. Improving it was limited by bandwidth. Mollenkopf described almost a decade of voting on ideas written on large post-it notes: "We could only ever go after a fraction of them, because there was time, there was money, there was knowledge."